**I want to run AI processing on participant video in the Zoom Video SDK for Windows. If I take the raw frames, I have to do the color conversion and drawing myself, correct?**

Correct. With the Raw Data Pipe, the self-rendered path, converting YUV to RGB and rendering are your job. Call `GetVideoPipe()` on an `IZoomVideoSDKUser` to get an `IZoomVideoSDKRawDataPipe`, then call `subscribe(resolution, delegate)`. The delegate is your `IZoomVideoSDKRawDataPipeDelegate`, and frames reach it through `onRawDataFrameReceived(YUVRawDataI420*)`.

```cpp
user->GetVideoPipe()->subscribe(res, delegate);
```

In return you get full control over the frames and can process, filter or record them. The Zoom plugin's singleton hierarchy guide recommends this path for custom effects, AI processing and recording.